**Which mistakes count as a malformed request at Anthropic's OAuth token endpoint?**

Three kinds of input make the Workload Identity Federation endpoint `POST /v1/oauth/token` return `400 invalid_request_error`, delivered in the standard API error shape. One is a badly formed `federation_rule_id`, so check the `fdrl_` ID. Another is a required body field that is missing; the always-required fields are `grant_type`, `assertion`, `federation_rule_id` and `organization_id`. The third is a `workspace_id` that is present but is neither a well-formed `wrkspc_...` ID nor the literal `default`, and here the response message names the expected format. The literal `default` works for the organization's Default Workspace but is deprecated, so use that workspace's `wrkspc_...` ID.